Before a program can call the Claude API, its developer needs an account and some means of authenticating. The account is a Claude Console account, and the Console's address is `https://platform.claude.com/`. Someone who would rather see the API at work in a browser ahead of writing code can open `platform.claude.com/playground`, which is the playground in the Claude Console.